**A CloudTrail event on our Claude EFS bucket says `anthropic-efs-maint-reclaim`. What is that label?**

That's a source identity, a fixed name for the job of a role session. The Enterprise Frontier Safeguards (EFS) Terraform file for Amazon S3 assigns them per role. For the five retained-data roles:

- ingest: `anthropic-efs-ingest`
- read: `anthropic-efs-read`
- media-erasure: `anthropic-efs-purge`
- verify: `anthropic-efs-verify`
- maintenance: `anthropic-efs-maint-manifest`, `anthropic-efs-maint-rewrite`, `anthropic-efs-maint-reclaim`, `anthropic-efs-maint-backstop`

Yours came from the maintenance role. Once CloudTrail data events are turned on for the bucket, every delete that a role makes is recorded with the role and its source identity. Files removed by lifecycle expiry don't appear in those events.